# One secret, two systems: the life of a Claude Tag Bundle credential

When Claude calls an outside service from Slack, the secret that authorizes the call matters in two places. The service accepts it, and Claude Tag stores it as a credential inside a Bundle and adds it, or an access token obtained with it, to Claude's requests. The Claude Tag API, a beta for Claude Enterprise organizations only, manages Claude Tag's copy. Several rules follow from that split.

*Rotation needs an overlap.* After an API update supplies a new secret, Claude Tag switches to it within about a minute, and work that is already in progress switches too. Leave the old secret valid for a few minutes before revoking it at the service.

*Deletion is one-sided.* Removing a credential cuts off the access that it gave Claude, again within about a minute. The secret itself remains usable at the service. A team responding to a leak therefore has a second job: revoking the secret where it was issued.

*Deletion is also final.* There is no undo, and the API never returns a stored secret. Only someone with their own copy can add the credential again.

*Identity depends on the route.* Each credential has an ID such as `apc_01SvpyRQK3nN6eH9uhRA7n1q`. Rotating through the API preserves it. If a person swaps the secret in claude.ai instead, the credential receives a different ID and the former one answers with `404`. A list request on the Bundle's credentials shows the current ID.